A recipe app built on the Claude Agent SDK might get this text back from its agent:

```text
**Chocolate Chip Cookies**
Prep time: 15 minutes | Cook time: 10 minutes
```

To use it, the app has to do four jobs itself: extract the title, convert "15 minutes" to a number, separate the ingredients from the instructions, and handle inconsistent formatting from one response to the next. The alternative is to define the desired shape up front and receive typed fields such as `"prep_time_minutes": 15`. That alternative is the SDK's structured outputs feature.